The managing editor of a trade magazine, Ingrid, wants her staff writers to use the style instructions in her Claude project without rewriting them. Her deputy, however, should be able to keep those instructions current.

Claude's project sharing, available on Team or Enterprise plans, offers two permission levels, selected when adding someone through the "Share" button to the right of the project name:

- **Can view:** members can see project contents, knowledge, and instructions, and they can chat within the project, but they cannot edit it.
- **Can edit:** members can modify project instructions and knowledge, update member settings, and actively contribute to the project.

Ingrid gives the writers "Can view," which still lets them chat in the project. Her deputy gets "Can edit." That level covers member settings as well as content, so the deputy can update those too.